A "vybit" is the Vybit platform's term for a notification endpoint. The word shows up throughout Vybit Notifications, the Claude marketplace plugin that connects Claude with Vybit, including in tool names such as `vybit_create` and `vybit_trigger`. According to its listing, the plugin lets Claude create and manage these endpoints and trigger push notifications with custom sounds.